Two emails reach a window cleaning company within a minute: a warm note praising the crew, and an angry one about a booking page that will not load. The developer, borrowing labels from Anthropic's example ticket routing prompt, assumes they belong in opposite categories.

Under those labels they share one. The prompt's few-shot examples, which are sample requests with answers for Claude to follow, assign `Support, Feedback, Complaint` to both kinds of message. In example 2, a family thanks staff for their compassion during a funeral. In example 9, a customer complains that pop-ups block the website and asks for help reaching account information:

```text
<summary>The user requests help accessing their web account information.</summary>
<intent>Support, Feedback, Complaint</intent>
```

The other valid labels are `Order Tracking` and `Refund/Exchange`. With this set on the Claude API, the team behind the combined label should expect praise and complaints alike.